**Walk me through one async call end to end, say a nightly report job.**

Here is the order on the Claude Messages API, with async tools on a supported model such as Claude Sonnet 5.6:

1. Claude calls your report tool with a `tool_use` block.
2. Your app starts the job and immediately answers with a `tool_result` block that has `status: "running"`.
3. The conversation goes on. Claude can make other calls and reply to the user, and then it waits by calling the wait tool (which your app declares and answers) or ends its turn.
4. When the job returns its output, your app sends the outcome in another `tool_result` block.
5. Claude answers using the report.

Your app runs the job and tracks it throughout.